**`stop_reason: "refusal"` on Claude Fable 5.1**

`stop_reason: "refusal"` is a value that a Claude API response can carry when the model is Claude Fable 5.1, which runs safety classifiers. It signals that the request was declined.

```json
"stop_reason": "refusal"
```

The value does not always mean that the request was harmful. Safeguard false positives occur, and benign coding requests to Claude Fable 5.1 can come back with this stop reason too.